Amara, a data analyst, has asked Claude Code four times to query her company's warehouse, and every attempt ends with `No such tool available`. Rewording the request has changed nothing.

One occurrence of this error needs no action, but repeated failures on the tools of one MCP server (the program that supplies those warehouse tools to Claude) are a reason to check that server's status. Claude Code offers two ways to do so. Inside the session, she can run:

```text
/mcp
```

From her shell, outside the session, she can run:

```bash
claude mcp list
```

Either one lets her see the server's status. If the warehouse server has failed, the fix is to reconnect it from `/mcp`, and she can then ask Claude for the query again.